**No diagnostics feature on my platform. Steps to pin down a Claude API cache invalidator by hand?**

There are four steps:

1. Log the full JSON body of several consecutive requests.
2. Strip every `cache_control` marker, since the moving breakpoint always differs between adjacent requests and doesn't invalidate anything.
3. Diff each adjacent pair of payloads.
4. Find the first divergence inside the overlapping region, meaning the part of the later request that should repeat the earlier one.

That first divergence is the point where the prompt cache was invalidated. Ignore the differences at the very end of the later payload, because a growing conversation legitimately adds a new turn there. The `usage` fields in the response tell you that the prefix broke, while this diff tells you where.